**Q: I'm requesting a Compliance Access Key tomorrow and don't know what permissions to ask for. I want Security posture change history, current ratings, and the person behind each sign-off.**

Those are three reads in the Compliance API, each with its own scope requirement:

| What you read | Scopes |
| --- | --- |
| Change history (Activity Feed activities) | `read:compliance_activities` |
| Current ratings (results endpoint) | `read:compliance_org_data` |
| The endpoint's `attested_by` field | `read:compliance_org_data` and `read:compliance_user_data` together |

A key with `read:org_audit` covers all three rows without any other scope.

The sign-offs are called attestations. `attested_by` holds the user ID of the person who attested, where the endpoint returns it. That ID is personal data, so tell the people who attest before you collect it.